# Code review: adding async tools to a release agent

The change under review adds async tools, a stable Claude Messages API feature, to an agent that runs on Claude Sonnet 5.5. The agent has three custom tools: a build, a file lookup, and a deploy. An ordinary call gets a single result and stops the conversation until it arrives. An async call gets more than one, so the conversation carries on while the tool works.

**The build tool.** Approved. Builds take minutes, which is the kind of work async tools are designed for, along with test runs and jobs on other systems.

**The file lookup.** Please return an ordinary result. The lookup finishes in seconds, and sending its result later usually adds a request and a response.

**The progress messages.** There's a bug here. The interim `tool_result` blocks for the build omit `status: "running"`. Only a block with that status is a running result, which keeps the call open. Every other `tool_result` block is a final result, so the first interim message ends the call. Add the status to each interim block.

**Naming.** The code calls every running result a progress update. The first result is the one in the `user` message directly after the call, and anything sent afterward for that call is a late result. A progress update is specifically a late result that is a running result, so the initial acknowledgment doesn't count as one.

**The deploy tool.** Hold this part until its output handling has been reviewed. Safe handling of async tool output matters most for tools that take a risky step, such as a deploy or a payment. It also matters for tools that return text from outside our control.